**Q: Odd one. My project sits at the top of a USB drive, and Claude only ran `rm -rf build`. There's no `/Volumes` anywhere in that command, so why did Claude Code show a mounted drive warning?**

Claude Code counts a relative target from your working directory. If you work in `/Volumes/USB`, this command targets `/Volumes/USB/build`:

```bash
rm -rf build
```

That resolved path matches the shape `/Volumes/<drive>/<name>`, where each placeholder is one path segment. A recursive `rm` on it gets the mounted drive prompt, which appears on macOS, Linux, and WSL with the reason `Dangerous rm operation on mounted drive path: <path>`. Approve the prompt to let the `rm` run.